**Q: Subagent declares its own MCP server inline. Claude Code doesn't start it. Trust issue?**

Quite possibly. Claude Code doesn't use inline `mcpServers` in the frontmatter of a subagent that comes from the repository or from an `--add-dir` directory until the folder itself is trusted. In a `claude -p` or SDK session in a never-trusted folder, those servers are skipped. They're also skipped in an interactive terminal session where you trusted only a parent folder (outside a git repository, in a subfolder of the trusted one), and no trust dialog is offered for them in that case. Check the debug log: the line for a skipped inline MCP server contains the exact `~/.claude.json` key to set in order to trust the folder by hand.